To bring whole identity provider groups under custom roles in Claude Enterprise, an admin assigns each chosen group to the "Custom" role and saves; the members change over when the next sync runs. The assignment is made in the role mappings section of Organization settings > Organization and access. This method is the group mappings path, and an organization that isn't already using group mappings should use the bulk assignment tool instead.